The `resources` array of `client.beta.sessions.create()` (Anthropic TypeScript SDK, Claude Managed Agents beta) accepts an entry with `type: "github_repository"`, which mounts a repository into the session. `url` identifies the repository, `mount_path` is where it is mounted, `authorization_token` carries the token (read here from `process.env.GITHUB_TOKEN`), and `checkout` selects what to check out, in this case the `main` branch.

```typescript
resources: [
  {
    type: "github_repository",
    url: "https://github.com/owner/repo",
    mount_path: "/workspace/repo",
    authorization_token: process.env.GITHUB_TOKEN,
    checkout: { type: "branch", name: "main" },
  },
],
```